**I expected the standard to dictate how my MCP App looks in every host. Why doesn't it? And does the working group take over apps built on the extension?**

MCP Apps, the official Model Context Protocol extension for interactive user interfaces, splits responsibility three ways. Hosts control their own user experience and visual design, so host-specific product and design decisions are out of scope for the MCP Apps Working Group. What the group standardizes is the interoperability and security contract. As for your second question, the group does not take apps over: individual app implementations are also out of its scope, and an app built on the extension stays the responsibility of its author. Visual design questions about a particular host belong with that host.